A help-desk engineer at a school-bus routing company wants a few lines for a notebook that fetch one record: the link between a particular Claude setup and a particular Slack channel.

The Claude Tag API, a beta for Claude Enterprise organizations only, calls the setup a Bundle and the link a Bundle target. With the Python SDK, `retrieve` reads one target. The target ID goes first, and the Bundle's ID goes in `bundle_id`:

```python
client = anthropic.Anthropic()

target = client.beta.organization.claude_tag.bundles.targets.retrieve(
    "btgt_011CZkZpBv9yQd6wKhAr8MnU1CZkZwPd5fSj8tMxUr3ZcH",
    bundle_id="capp_011CZkZjLP1cWxj5EtMmdgbq",
)

print(target.type)
```

Both values are needed because a target doesn't hold its Bundle's ID. The first argument is the opaque target ID, never the Slack channel's own ID.